**I set `workflows.enabled` to false on our self-hosted Claude Managed Agents server. How can I confirm it took effect?**

Try to create an agent that has dynamic workflows (beta) switched on, using this multiagent configuration:

```json
{ "type": "multiagent_20261001", "workflows": { "type": "enabled" } }
```

With workflows off, your server answers with a `400` error that includes `this server runs no workflows`. That error is the confirmation. If you don't get it, check that `enabled: false` is nested under `workflows:` in the settings file rather than in `.env`, and that you applied the change.